**Seeing a usage limit coming**

Claude Code can alert you ahead of a block, once you have consumed most of a usage window, with text like `You've used 85% of your session limit · resets 3:45pm`. If you would rather track the remaining allowance yourself, there are two ways. Desktop app users click the usage ring. With a custom status line, you include the `rate_limits` fields in it.